**When a plugin can't see a shell variable during an eval**

Most of your shell environment is withheld from a Claude Code plugin eval run, so a toolchain setting that your plugin reads in normal sessions may be missing there. `claude plugin eval` (v2.1.269 or later) lets through `PATH`, locale and similar basics, proxy and certificate settings, model provider selection and authentication variables, and most, though not all, `ANTHROPIC_*` and `CLAUDE_CODE_*` configuration. One more prefix is on the allowlist for everything else: export the value as an `EVAL_*` variable.